**Who is inspected** is the area of the Inference hooks settings page where a Claude Enterprise organization scopes inspection by role. Inference hooks send prompts and tool calls, by default, to the organization's AI security server and wait for an allow or deny verdict before Claude processes them. A single switch, **Limit by role**, controls everything in this area. Once the switch is on, the **Inspect** setting begins at **Everyone except excluded roles**, and **Only selected roles** is the other choice.